**Keeping the deadlines from a long document**

A grant writer at a community theater, Hannah, has a long funder guideline document. She wants Claude to know the submission deadlines and word limits whenever her colleagues ask in their Slack channel, and she assumes that uploading the file once stores the whole thing.

Claude Tag memory works differently: Claude saves the details you name, not the file itself. To get information from a document into memory, attach the file and say what to remember. Hannah attaches the guidelines and writes:

```text
@Claude remember for this channel: the submission deadlines and word limits in the attached guidelines.
```

The deadlines and limits go into memory, while the document does not. Hannah can confirm what was kept by asking `@Claude what do you remember about this channel?` and can correct any wrong entry by telling Claude to update it.